**Q: We have some long write-ups, and I'd hate to chop them into little notes. Can an entire document go into Dazzer and come back out later?**

Yes. The Dazzer plugin in the Claude plugin marketplace includes a skill for this, named handing-over-documents. It describes how a whole document reaches the Dazzer memory, which you and your team's AI tools share, and how the document is read back. The skill covers handing over writing that was read together with its description. It also covers sending a file or a folder over the web. For the return trip, it covers reading a document back quoted.